Rogo's decision to use Claude was most directly tipped by artifact creation, according to Strib Walker, Head of Product at the finance AI company. Its most recent benchmarks at the time of his Q&A with Anthropic focused specifically on artifact generation in PowerPoint and Excel, the primary formats of real-world financial analysis and reporting. Walker said Claude showed strong improvements in PowerPoint generation. The Claude models integrated across Rogo's platform were Claude Opus 4.7 and Claude Sonnet 4.6.